**How do I pull all pending work after a webhook in Python?**

*I've only used `EnvironmentWorker.run()` for Claude Managed Agents. What does the webhook-triggered version loop over?*

It iterates over the work poller from the Python SDK's beta namespace with `async for`. Each iteration yields one claimed work item:

```python
async for work in client.beta.environments.work.poller(
    environment_id=environment_id,
    environment_key=environment_key,
    block_ms=None,
    reclaim_older_than_ms=2000,
    drain=True,
    auto_stop=False,
):
    ...
```

Those are the exact arguments that Anthropic's sample handler uses to drain the queue: `block_ms=None`, `reclaim_older_than_ms=2000`, `drain=True`, and `auto_stop=False`. `client` is an `anthropic.AsyncAnthropic` instance authenticated with the environment key. Start this loop when `session.status_run_started` fires, and pass each `work` item to `handle_item()` in the loop body. Prebuilt self-hosted workers are in beta.